For a pub-quiz host app that streams Claude's replies, the developer's error handling looks only at the stop reason on the last message. Is that enough to catch output in the wrong shape?

Not always. The app uses the Claude SDK tool runner (beta), which automates the tool-calling loop. Wherever message threads are available, the runner uses one by default, without being asked. In the rare case that output doesn't match its schema, some streams in a thread end with an API error.

The app should therefore handle an API error from the stream, and also check the final message for `schema_enforcement_failed`, the stop reason that models later than Claude 5.5 can give for a mismatch. The thread is a default rather than a requirement: the runner can also be run without one.